**I've never used TheySaid. I assume I need to go register on their site and set up a workspace before adding the plugin to Claude?**

That step isn't necessary. The TheySaid plugin for Claude, which runs AI-powered usability tests from the chat, requires no existing TheySaid account. Its Claude marketplace listing says: "No existing account needed: the OAuth flow handles sign-up and workspace creation inline." OAuth is the authorization step used to connect the plugin, and here that same flow creates your account and your workspace as part of connecting. A newcomer can therefore start from the plugin with no prior registration.